**When a marketplace and its settings declaration disagree**

If your user or managed settings declare a plugin marketplace under `extraKnownMarketplaces`, Claude Code expects the registered catalog of that name to have the declared source. Trying to add a conflicting one with `claude plugin marketplace add` fails with `Cannot add marketplace`. An entry that is already registered and conflicts gets ignored, and you repair it by changing the declaration or adding the marketplace again from the declared source. The reason shown for that case is `Its source doesn't match its extraKnownMarketplaces entry in user or managed settings`.